Census lookups pile up quickly in a genealogy agent that a developer is writing in Java. After dozens of record searches, the conversation is mostly old tool traffic, and a home-made loop trims the message list before each call. Context editing on the Claude API is the feature for clearing such content.

Context editing is beta in the Java SDK. The request is sent with `client.beta().messages()` and built from the `MessageCreateParams` in `com.anthropic.models.beta.messages`. Its configuration starts like this:

```java
.contextManagement(BetaContextManagementConfig.builder()...)
```

The configuration needs an edit strategy, which says what gets cleared. `BetaClearToolUses20250919Edit` targets tool uses and matches the genealogy agent's problem. The alternative, `BetaClearThinking20251015Edit`, targets thinking. A strategy's trigger is a separate `BetaInputTokensTrigger` object handed to the edit's builder. Running `javap` on the edit and trigger classes reveals the exact setter names.